**`Bash(git commit *)` vs `Bash(git commit*)` in `--allowedTools`. Same thing?**

They differ, and the space is the reason. Claude Code's `--allowedTools` flag takes permission rule syntax. Written with a space followed by `*`, `Bash(git commit *)` matches `git commit` whether or not arguments follow it. Drop the space, and `Bash(git commit*)` becomes broader: it would also match `git commit-tree`, which is a different command.

To allow only `git commit` and its arguments in a non-interactive run, use the spaced form:

```bash
claude -p "Look at my staged changes and create an appropriate commit" \
  --allowedTools "Bash(git commit *)"
```